Devon's ticket-routing script asks Claude which team should own each support request. The reply arrives as three friendly paragraphs, and his code digs the team name out with a regular expression after waiting for all of it.

What Devon needs is output token management, a latency lever described in the Claude Cookbook notebook "Latency Optimization on the Claude API". It controls how much the model writes, in two ways: prompt for shorter answers, or use structured outputs. For his router, he could ask in the prompt for a brief reply or switch to structured outputs on the Claude API. The measurement that matters to his script is time to last token (TTLT), meaning how long it takes to get the entire final response, since his code reads nothing until the reply is complete.